**Q: My days go from pulling market data to a spreadsheet model to a slide deck. If Claude helps with the model, do I have to re-explain everything when I get to the slides?**

No, according to Anthropic's "Cowork and plugins for finance" announcement. Claude can move between Excel and PowerPoint while carrying context from one app to the other, so retrieving data, updating models and building deliverables run as a single continuous task. Anthropic says this means an end-to-end finance workflow, starting with research across market data providers and going through to updating a model and building the deck, can happen in one session without switching tools or losing context. The capability was released as a research preview.